**The `Prerequisite standards` row**

`Prerequisite standards` is the fifth row of the meta block, the six-row description of a math check produced by the `k12-check-for-understanding` skill in Anthropic's `k12-teacher-skills` repository. It lists the 1–3 most relevant backward-progression standards, meaning earlier standards in the progression, each given as a code plus a short gist. The file `references/math.md` adds a consistency condition: these must be the same codes to which the teacher guide routes prerequisite-gap responses, which are answers showing that prior-grade content is not yet secure.